**One credential setting for both SDK and CLI**

Developers who prefer not to use the browser sign-in of the `ant` command-line tool can authenticate to the Claude API by creating an API key. A single shell setting then serves SDK programs and `ant` commands, since both look for it without further configuration. Set as shown below, it lasts no longer than the shell session where it was entered. The variable is `ANTHROPIC_API_KEY`:

```bash
export ANTHROPIC_API_KEY="sk-ant-..."
```